**Which deletions Claude asks about, and which it doesn't**

Files that a Claude task keeps for its own use, in the cloud or locally, fall outside Claude's default prompt before deletion. So do actions taken through computer use, where Claude clicks and types in your apps directly. The prompt is scoped to one place: when Claude is about to permanently delete files in a folder you've connected through Claude Desktop, it checks with you first by default. This is the connected-folder deletion protection in Claude's Cowork tasks.